Luis is a freelance web developer whose client sells bicycle parts online. The client complains that Facebook reports more purchases than the shop's own order list shows, and that some purchase amounts look wrong. Luis suspects that sales are being counted twice.

The `facebook-ads-conversion-qa` skill covers this kind of check. It ships in Facebook Ads Optimizer - Automations.app, a plugin listed in the Claude marketplace. According to the listing, the skill reviews Meta Pixel/CAPI event coverage, duplicate events, diagnostics, purchase values and measurement discrepancies. CAPI stands for Conversions API. Duplicate events speak to Luis's double-counting theory, purchase values to the odd amounts, and measurement discrepancies to the gap between the two totals.

One condition applies: the listing says "Use owner-provided evidence only." Luis needs the shop owner to supply the evidence, and the review rests on that material alone.